A hotel group's agent updates room rates in booking dashboards, using Claude Opus 5.6 with the browser use toolset on a 3840x2160 px display. The developer skipped resizing because big photos in ordinary messages had always been accepted. The first full-size screenshot comes back with a validation error.

Screenshots and zoom images returned as `tool_result` content to the computer use and browser use toolsets are an exception to automatic downscaling. If one exceeds the model's long-edge limit or its visual-token limit, the API rejects it.

The application therefore has to resize each capture before returning it. Claude 4.7 and later models allow a 2,576 px long edge and 4,784 visual tokens (28×28-pixel patches), while all other models allow 1,568 px and 1,568 tokens. On Claude Opus 5.6, shrinking the capture to 2576x1449 px fits both limits, and so does 1920x1080 px.